The `$server` shell variable holds the name of the server's Deployment when you restore a database backup of self-hosted Claude Managed Agents on Kubernetes. Set it by selecting the label `anthropic.com/role=server` in the `cma-server` namespace, then print it:

```bash
server=$(kubectl -n cma-server get deployment -l anthropic.com/role=server -o jsonpath='{.items[*].metadata.name}')
echo "$server"
```

If nothing prints, check that `kubectl` points to the right cluster.